Three pieces of information describe a mounted input in a Claude Managed Agents (beta) session: what kind of resource it is, which uploaded file it is, and where it should be mounted. In the Python SDK they become the keys `"type"` (with the value `"file"`), `"file_id"` (copied from the uploaded file's `id`) and `"mount_path"`. The resulting dict goes into the session's `resources` list.

```python
file_resource = {"type": "file", "file_id": file.id, "mount_path": "/data.csv"}

session = client.beta.sessions.create(
    agent=agent.id,
    environment_id=environment.id,
    async_tools={"type": "enabled"},
    resources=[file_resource],
)
```